**Capping or uncapping a skill listing in Terraform**

Every skill is fetched by default when a configuration reads the `anthropic_skills` data source of the Anthropic Terraform provider, which is in public beta. A ceiling on the number of fetched items comes from one optional numeric argument, `max_items`. Two cases remove the ceiling entirely: omitting the argument, and giving it the value 0. The two blocks here therefore both fetch all items.

```hcl
data "anthropic_skills" "unset" {}

data "anthropic_skills" "zero" {
  max_items = 0
}
```